Two engineers at a board-game publisher are writing an internal wiki page about their playtesting agent, which keeps talking to designers while long simulations run. The wiki template has a row for each eligibility status of the underlying feature. One engineer guesses that the HIPAA row might change depending on which options the session uses.

It does not change. The agent relies on async tools in Claude Managed Agents, a beta feature that lets an agent respond to messages while tool calls run, and its HIPAA status is "Not eligible." That status applies to Claude Managed Agents and all of its sub-features. A session created with `async_tools` set to `{"type": "enabled"}` is not eligible for HIPAA, and neither is a session that leaves the setting out. The engineers can write a single entry for the whole product, covering the endpoints `/v1/agents`, `/v1/sessions`, and `/v1/environments`.